**Which kinds of tool call can actually run in the background?**

*We're planning an agent on the Claude Messages API with our own tools, an MCP server and some server tools. I'd like all of the slow ones to be async.*

Only one kind qualifies: a call that Claude makes directly to a custom tool, meaning a tool your application runs. You make it async by answering with a `tool_result` whose `status` is `"running"` and sending a second `tool_result` later.

Server tool calls, MCP connector calls, and calls that Claude's code makes through programmatic tool calling can't be async. You can still use those three features in a request that has async tools, but with limits on what each follow-up message may contain. Async tools need no beta header of their own.